The `notifications` object in the Zoom plugin's Scribe batch submit example configures webhook notification for a Zoom Scribe batch job. It has two fields, `webhook_url` and `secret`. Neither value shown is real: the URL uses `example.com`, and the secret is the placeholder string `replace-me`.

```json
"notifications": {
  "webhook_url": "https://example.com/webhooks/scribe",
  "secret": "replace-me"
}
```